While writing a hook that looks at which file Claude Code is about to read, a backend engineer named Amara finds that her editor offers no type for the tool's input. She wonders whether her declarations file is stale or incomplete.

The behaviour is expected. In the `mods/` folder of the anthropics/claude-code repository, which holds the plugins that ship inside Claude Code, the file `types/claude-code.d.ts` is generated. Its text is the same, byte for byte, as the declarations embedded in the engine. It holds no tool table, and for that reason a tool's input is untyped there. A hook that reads a field of that input, such as a Read's `file_path`, narrows it. Amara leaves the generated file alone and narrows `file_path` in her own hook before using the value.